**Q: While reviewing a pull request I found `model-context-window-exceeded-2025-08-26` among the beta headers on our Claude API calls. What is it for?**

That beta header is meant for models earlier than Claude 4.5. By default, those models reject a request with a validation error when input tokens plus `max_tokens` add up to more than the context window. With the header, the Claude API accepts the request, and if generation reaches the window's limit, the response ends with `stop_reason: "model_context_window_exceeded"`.

Claude 4.5 models and newer already behave this way without the header. It also doesn't help when the input alone is larger than the context window: every model rejects that with a 400 `invalid_request_error` ("prompt is too long").